Daily checks take over in self-hosted Claude Managed Agents once risk detection has run its first check. Risk detection reviews agent sessions by calling Claude Haiku 5.5, and each daily check picks its sessions by what has happened since the last check. Two kinds qualify: sessions that are new, and sessions that have changed. The first check works differently, covering sessions from the last 28 days.